**Worked example: defining and later updating a weather tool in Claude Managed Agents**

A developer gives an agent a custom tool, one that the developer's application will execute. Their client already checks `evaluated_permission` on each call, no person needs to approve a weather lookup, there is no irreversible effect, and an end user's request is a fine reason to run it. Those conditions point to `auto`. Had any of the last three been reversed, `always_ask` would be the recommended choice.

```json
{
  "tools": [
    {
      "type": "custom",
      "name": "get_weather",
      "description": "Fetch current weather for a city.",
      "input_schema": {
        "type": "object",
        "properties": {
          "city": { "type": "string", "description": "City name" }
        },
        "required": ["city"]
      },
      "permission_policy": { "type": "auto" }
    }
  ]
}
```

`permission_policy` sits beside `input_schema` on the tool. The wording of `name` and `description` matters here, since the `auto` policy depends on both. For a tool that modifies something, the description should spell out what gets changed.

Later the developer edits the description and prepares an update containing only `type`, `name`, `description` and `input_schema`. Sending that would be a mistake. An update replaces `tools`, so the missing policy would silently become `always_allow`. The corrected update repeats `"permission_policy": { "type": "auto" }`.

The developer's deploy job then needs to decide whether future updates are necessary. It reads the agent and compares only the fields the developer set, ignoring everything else, because the read can include fields and defaults that were never part of the request.